**Open Verification Portal** is the button that starts an Enterprise Frontier Safeguards (beta) application on Claude Platform on AWS and on Claude Models on Google Cloud (Anthropic managed). It sits on the Console's Grants or Programs page, and the Console is the only way to sign in to the portal on these platforms. After signing in, click **Apply** on the **Enterprise Frontier Safeguards** card, then **Start application**. Anthropic emails its decision, but that message might not arrive here, so look in the portal as well.